A podcast network's producers maintain a shared spreadsheet with one row per build of their show-notes plugin: who sent it and a line about what changed. The rows are often missing or late.

Claude Enterprise organizations get both columns from the Plugins API. Besides the fields that mirror the plugin's served version, each `plugin_version` object carries `created_by`, which identifies the uploader, and `release_notes`, which holds the text supplied with the upload. This excerpt shows an upload made with an API key:

```json
{
  "type": "plugin_version",
  "release_notes": "Adds the call-prep command.",
  "created_by": { "type": "api_actor", "api_key_id": "apikey_01Nq9vN6rT2zH7uW4bX5mR8s" }
}
```

The notes are kept as supplied and appear in claude.ai's version history, so the pipeline should send a useful `release_notes` value with every upload. Listing the plugin's versions with the `read:plugins` scope then replaces the spreadsheet. Scripts should allow for a `created_by` of `null`.